**Most of our conversations never hit a slow tool. Why declare the wait tool from turn one rather than when it's first needed?**

Two Claude API rules for async tools point that way. First, any request whose `messages` hold a running result (`"status": "running"`) or a late result (a call's output sent afterward) must include the wait tool entry. That requirement continues after all async calls have ended.

Second, inserting the entry midway modifies `tools`, and that affects prompt caching and preserved thinking. So put this entry in the conversation's first request and in each later request that sends `tools`:

```json
{ "type": "wait_20261101", "name": "wait", "max_wait_seconds": 600 }
```

Async tools also require a model that supports them.